**Q: Zoom RTMS has metadata message types from 23 to 27, so I figure metadata is available for every kind of media. Is that so?**

Not according to the RTMS reference in the partner-built Zoom plugin for Claude. The `RTMS_MESSAGE_TYPE` enum does define five server-to-client metadata types, but four of them are listed as reserved.

Type 23, `META_DATA_AUDIO`, is described simply as audio metadata. The reserved ones are:

- 24 `META_DATA_VIDEO`, reserved video metadata
- 25 `META_DATA_SHARE`, reserved share metadata
- 26 `META_DATA_TRANSCRIPT`, reserved transcript metadata
- 27 `META_DATA_CHAT`, reserved chat metadata

Audio is the only one of the five without the reserved label.